**Q: My OAuth 2.0 client credentials connector saved fine on claude.ai, with the client secret as a self-hosted Agent Proxy secret reference. Yet every request is refused. I did fill in a resource. Related?**

Yes. When the client secret or private key is a secret reference (`secret:<id>`, with the value kept on the proxy's side), OAuth 2.0 client credentials have two limits:

* **Additional headers**: the form doesn't save the credential.
* **A resource or additional parameters**: the credential saves, but each request that uses it is refused.

Your case is the second one, so the successful save didn't mean that the credential was usable. A client credentials credential with a reference has to go without additional headers, a resource, and additional parameters.